**Am I right that the BusyCal plugin for Claude has dedicated tools for availability, so it isn't limited to searching through events?**

Yes. The BusyCal plugin in the Claude marketplace includes two tools for this purpose, `query_availability` and `find_next_available`. They correspond to two abilities the plugin's listing names: checking your availability and finding free time. Both are listed separately from the event search tool `query_events`, and like the rest of the plugin they work through BusyCal on your Mac.